Kenji, a freelance DevOps consultant, is checking a new client's setup and only wants to glance at a handful of environments to learn how they are named. Later, for his handover notes, he will need every one of them. Both needs are handled by `max_items`, an optional Number argument of the `anthropic_beta_environments` data source in the Anthropic Terraform provider.

`max_items` sets the maximum number of items to fetch. If it is unset or 0, all items are fetched. A value of 0 therefore means no limit, and it does not produce an empty list.

```hcl
data "anthropic_beta_environments" "sample" {
  max_items = 5
}

data "anthropic_beta_environments" "everything" {
  max_items = 0
}
```

The first block fetches at most five environments. The second fetches all of them, as it would if `max_items` were left out.